Grace tests a Kotlin chatbot for a property-management firm. After a sprawling question, the output ends with "[Stopped after 10 tool-use turns]", and she files it as a possible crash.

It is intended behavior in the Kotlin MCP (Model Context Protocol) client tutorial. `processQuery` limits tool rounds with `MAX_TOOL_TURNS`, set to 10. On reaching the cap it keeps the last response's text, runs no further tools, and notes whether any were still requested:

```kotlin
var wantsTools = false
response.content().forEach { block ->
    when {
        block.isText() -> finalText.add(block.text().get().text())
        block.isToolUse() -> wantsTools = true
    }
}
if (wantsTools) finalText.add("[Stopped after $MAX_TOOL_TURNS tool-use turns]")

return finalText.joinToString("\n")
```

The notice appears only when Claude's final response asked for more tools; a text-only response is returned without it. The client uses protocol version 2025-11-25 (latest stable Kotlin SDK) and can't connect to servers that accept only 2026-07-28.